In the Code with Claude session on composing multi-agent systems with skills and MCP, the teaching method is hands-on. According to the session's description, participants inherit an inventory agent that is 402 lines long and decompose it live on Claude Managed Agents. After every change they run evals, or evaluations, "to see what flips." The exercise is how attendees learn the framework for placing logic in a tool, a skill, or a subagent.